**How do I retire a workload identity federation rule through the Claude API?**

Q: We have a federation rule we no longer use. What's the call to take it out of service?

A: Use the Archive Federation Rule endpoint of the Claude API. A federation rule binds an external OIDC identity to Anthropic, and you archive one with a POST that carries the rule's ID in the path:

```
POST /v1/organizations/federation_rules/{federation_rule_id}/archive
```

The path parameter `federation_rule_id` is a string holding the ID of the rule you want archived, for example `fdrl_01SDCCSbTxrXDpWc1phhtcfK`. Authenticate with an OAuth access token that has the `org:admin` scope, since this endpoint rejects Admin API keys.